**Headers that stay the same across platforms when counting Claude tokens**

URLs and credentials change from one cloud platform to the next, but two header lines can be copied unchanged between Anthropic's curl examples for the beta count_tokens method on Microsoft Foundry, Google Cloud (Anthropic managed), Claude Platform on AWS and Amazon Bedrock. One marks the payload as JSON and the other states the version `2026-10-21`. Their names are `Content-Type` and `anthropic-version`, shown here in a Microsoft Foundry call:

```bash
curl https://$ANTHROPIC_FOUNDRY_RESOURCE.services.ai.azure.com/anthropic/v1/messages/count_tokens \
    -H 'Content-Type: application/json' \
    -H 'anthropic-version: 2026-10-21' \
    -H "api-key: $ANTHROPIC_FOUNDRY_API_KEY" \
    -d '{"messages": [{"content": "Hello, world", "role": "user"}], "model": "claude-opus-5-5"}'
```